No token revocation stands between a stopped beta MCP tunnel and its permanent retirement in Claude Enterprise. A tunnel with the banner "This is a beta tunnel" has no connect tokens or setup tokens, so there are none to revoke first. The task goes to an Owner, who picks out the tunnel by its old domain and opens the three-dot menu. The option to choose is **Archive**, and there is no way to reverse it.